**Review checklist for a skill built from skill-template.md**

`skill-template.md` is a reference file of the data-context-extractor skill, found in the data plugin of Anthropic's GitHub repository anthropics/knowledge-work-plugins. It serves as the template for a new company-specific data analysis skill, and its opening instruction is to replace all `[PLACEHOLDER]` values. A draft can be checked against the template with the questions below.

**Completeness and shape, from the Customization Notes**

- Is any `[PLACEHOLDER]` text still present? All placeholders must be filled.
- Does the draft keep a section that the company has no use for? Unused sections are removed, as with dashboards for a company that has none.
- Can a reader scan it? The notes ask for liberal use of tables and code blocks.

**Standard Filters**

- Does the draft say that the filters always apply unless the skill is explicitly told otherwise?
- Are test and internal data excluded by setting both flag columns to `= FALSE`, following `WHERE [TEST_FLAG_COLUMN] = FALSE AND [INTERNAL_FLAG_COLUMN] = FALSE`?
- Are invalid or fraudulent records excluded, following `AND [STATUS_COLUMN] != '[EXCLUDED_STATUS]'`?
- Is there a "When to override" list stating the scenarios in which normally excluded data is included?

**Performance Tips**

- Does the draft name the partition column to filter by first, which reduces the data scanned?
- Does it advise using `LIMIT` during exploration of large tables?
- Does it name the aggregated table to prefer over the raw table when possible?

The filters and two of the three performance tips contain bracketed names in the template, so both belong in the search for leftover placeholders.